`SKILL.md`, the main instruction file of an Agent Skill, is loaded on demand: Claude reads it only when the Skill becomes relevant. On-demand loading postpones the token cost but does not remove it. From the moment Claude loads the file, each of its tokens competes with the conversation history and the other context in the window. For that reason a `SKILL.md` should be written concisely even though it is absent from the context at startup.